The write tools in Claude's Microsoft 365 connector cover mail and calendar work. With them turned on, Claude can draft email, send it and organize it. It can also manage events on the user's calendar and change mailbox settings. These actions are available on Team and Enterprise accounts once a Microsoft Entra administrator has consented to the updated permission set and an admin has enabled the tools for the organization.